**Getting `user_profile_billing_not_authorized` after a customer disconnected**

*We bill customers' Claude organizations through Claude Platform OAuth. One connection was revoked yesterday, and now the Claude API rejects our calls for that customer. Is this an outage?*

No, this is the expected behavior. In Claude Platform OAuth, which is in beta, once a connection ends the Claude API refuses requests that bill that customer and returns `user_profile_billing_not_authorized`. The tokens issued for the connection also stop working.

One caveat applies to older integrations. If the connection was approved with the deprecated `org:billing_attribution` scope instead of `billing:attribution`, its access token might continue working until it expires.